After a Tuesday training session on Claude's integrations, an enablement manager at a publishing house wants to see what people used on that one day and nothing else.

The Get Connector Usage endpoint of the Claude API handles this through its optional `date` query parameter, which selects the day to report on:

```
GET /v1/organizations/analytics/connectors?date=2026-04-14
```

The value is a UTC date in YYYY-MM-DD format, so the day follows UTC rather than her office clock. It can be no earlier than 2026-01-01, and data is typically available with a 1-day lag, so Wednesday is usually the soonest she can look. A request uses either `date` or `starting_date`, which opens a date range, and never both. Her organization needs a Claude Enterprise plan and an API key with the `read:analytics` scope.